Local organizers of Claude communities have a place to tell one another what's working in their cities and to have a say in how their program develops. That place is a private Slack shared with the Anthropic team and the other organizers. Access comes with membership in the Claude Community Ambassadors program, which Anthropic runs.